Elena, a financial modeler who scripts in her spare time, has just edited her zsh config so that Claude Code will start with Opus 5 by default. She ran these two lines and wonders whether she is done:

```bash
echo 'export ANTHROPIC_MODEL="claude-opus-5"' >> ~/.zshrc
source ~/.zshrc
```

Two steps remain after exporting the `ANTHROPIC_MODEL` environment variable and sourcing the file. First, she closes the terminal completely and reopens it. Second, she starts Claude Code in that fresh terminal session:

```bash
claude
```

Opus 5 is now the default for all her future Claude Code terminal sessions, and running `/status` inside Claude Code shows the current model if she wants to verify it. Bash users follow the same closing steps after editing `~/.bashrc` and running `source ~/.bashrc`.